Covered Models, in Anthropic's commercial products, require 30-day data retention. They aren't available with zero data retention (ZDR) enabled, unless Anthropic has expressly authorized it for the organization. The same restriction reaches Claude Code: while an organization has ZDR for Claude Code, Claude Code can't use Covered Models, again with the exception that Anthropic may have expressly authorized it for that organization.